**If I clear the webview in a Zoom Layers app it only disappears and the app keeps going, yes? And what do the other clear calls need?**

Yes. `clearWebView()` hides the webview while the app continues running. The Layers API has one clear method per element type, shown in the Zoom plugin's Layers API reference in Anthropic's knowledge-work-plugins repository:

```javascript
await zoomSdk.clearParticipant({ participantUUID: 'uuid' });
await zoomSdk.clearImage({ imageId: 'id-from-drawImage' });
await zoomSdk.clearWebView();
```

For a participant's video, pass `participantUUID`, the meeting-specific participant identifier, and avoid `participantId`, which is deprecated. An image is cleared by the `imageId` that came back in the `drawImage` response.